**Which parts of the Zoom Video SDK API matter on macOS**

When working with the Zoom Video SDK on macOS, the parts of the API singled out for attention number four: chat/command and auxiliary helpers, delegate/event callback contracts, helpers for video, audio and share, and session context and lifecycle. This selection comes from `macos-reference-map.md`, the macOS reference map in the video-sdk skill of the partner-built Zoom plugin for Claude, published in the GitHub repository anthropics/knowledge-work-plugins.